**To save money I cut my Claude Haiku 5.5 routing prompt from roughly 800 tokens down to 400. Could that edit affect prompt caching?**

Yes. The minimum cacheable prompt length on Claude Haiku 5.5 (`claude-haiku-5-5`) is 512 tokens. Your 800-token version cleared that threshold, while the 400-token version falls below it and is too short to cache.

Compare the rates before settling on a length. For prompts up to 100,000 tokens, Claude Haiku 5.5 charges $0.10 per million input tokens and $0.01 per million tokens read from the cache; other models price cache reads differently. Measure the length with this model in mind, too: its tokenizer counts the same text as approximately 30 percent more tokens than Claude Haiku 4.5 does.